**Session recap and idle compaction in Claude Code**

Session recap and idle compaction are two Claude Code features that can use tokens while you are idle. They count as background token usage, meaning consumption that happens without you sending a prompt at that moment. Each of the two can be turned off if you do not want it drawing on your usage.